**Enforcement fields and timestamps in the sample new profile**

Create User Profile, the Claude API call at `POST /v1/user_profiles` that registers a platform's end customer, returns enforcement fields and timestamps along with the profile ID. In Anthropic's example response, the new profile's `enforcement_status` is `"unrestricted"`, `enforcement_actions` is an empty array, and `created_at` equals `updated_at`, the time of last modification.

```json
"created_at": "2026-03-15T10:00:00Z",
"enforcement_actions": [],
"enforcement_status": "unrestricted",
"updated_at": "2026-03-15T10:00:00Z"
```